**Comparing the Three Components of Hermoso Ads Reporting**

Hermoso AI's Hermoso Ads Reporting plugin for Claude ships with a connection to app.hermoso.ai, which carries the same name as the plugin, and three components: ads-report, campaign-analyst and site-analytics. They differ in what they read and what they produce.

| Component | What it reads | What it gives |
|---|---|---|
| ads-report | The user's own connected ad accounts | One performance report across those accounts |
| campaign-analyst | The last 14 days of campaign results from connected ad accounts | What to scale, pause, fix and test |
| site-analytics | The user's website analytics | Traffic, conversion and search data |

Both ads-report and campaign-analyst draw on connected ad accounts. The job of ads-report is to pull a single report with Hermoso across Meta, Google Ads, LinkedIn, TikTok, Microsoft Advertising, Reddit, Pinterest, X and ChatGPT Ads. By contrast, campaign-analyst reads a paid-ads account the way an analyst would and converts 14 days of results into four kinds of recommendation.

The third component, site-analytics, turns to the website. From Google Analytics 4 it reads traffic and conversions, broken down by source, campaign and landing page. From Google Search Console it reads queries and pages, and it also reads search data from Keyword Planner.